Three problems have to be caught when an MCP client presents a URL as its client ID: a fetched document whose `client_id` differs from that URL, an authorization request whose redirect URI is not among those in the document, and a document that is invalid JSON or lacks required fields. Checking for each one is a MUST for the authorization server under the Client ID Metadata Documents rules of the Model Context Protocol (MCP) specification, version 2026-07-28.